**Briefing: concomitant therapy in the clinical-trial-protocol skill**

*Subject.* Concomitant therapy is any medication that a participant takes alongside the study intervention. The clinical-trial-protocol skill in Anthropic's anthropics/healthcare repository has Claude cover it in protocol Section 6.6, with a target of 50 lines. The skill's output is a preliminary protocol and does not constitute FDA or IRB approval.

*Allowed.* Participants may take standard of care for the underlying disease, supportive care, medications for comorbidities, and rescue therapies for breakthrough symptoms. Over-the-counter medications are generally permitted unless contraindicated. Vitamins and supplements are also generally permitted, and they have to be documented.

*Prohibited.* The skill offers four examples, three of which carry conditions:

- Other investigational agents.
- Chemotherapy, unless it is specified as a combination.
- Immunosuppressive agents, with exceptions specified for managing immune-related adverse events.
- Strong CYP450 inhibitors or inducers, if drug-drug interactions are expected.

When a participant has taken such a drug before, the protocol should state a washout period, the time off the drug before enrollment.

*Required.* Section 6.6 names the standard of care that must continue because withholding it would be unethical. It also describes background therapy when the study intervention is added on top of standard of care.

*Recording and review.* Each visit captures every concomitant medication with seven items: drug name, dose, route, frequency, indication, start date and stop date. Changes are documented in real time, and the medications are recorded in the electronic case report form (eCRF). At those same visits the investigator reviews the medications for drug-drug interactions and for anything prohibited.